Not every outbound connection of an MCP tunnel deployment in Claude Enterprise uses your network's forward proxy. The ones bound for Anthropic do. The others, such as pulling images, have to be given their own route before you deploy. Because the forward proxy is limited to traffic toward Anthropic, you have no list of exceptions to write, so `NO_PROXY` isn't needed. Set `HTTPS_PROXY` on the setup component and the tunnel client, and don't set `HTTP_PROXY`.